**Making a mod's pane larger or smaller**

A pane that a mod draws in Claude Code can sit beside the transcript or above the prompt. Resizing a pane beside the transcript alters how wide it is, while resizing one above the prompt alters how tall it is. To enlarge the focused pane with the default keys, press Ctrl+X and then Left or Up. To reduce it, press Ctrl+X and then Right or Down. The enlarging action is named `pane:grow` and the reducing action is `pane:shrink`; these are the names to use when rebinding them under the `Pane` context in `~/.claude/keybindings.json`.